**Q: I pulled a value from one column of a multi-column table in doc-extract's text output. When do I need to double-check it, and how do I do that without rendering the whole document?**

The doc-extract skill in Anthropic's Claude for Healthcare plugin sets two conditions: the answer comes from one column of a multi-column table, and the document has no redundant restatement of the value elsewhere. When both hold, verify the value by reading the original page directly before treating it as ground truth, because such columns can interleave in extracted text.

The `=== [page N] ===` anchor in the extracted text tells you which page to read. Pass that number to the Read tool's `pages` parameter, for example:

```
pages: "37"
```

This renders just that page to vision instead of the whole document.